A job-listings site classifies postings with Claude. One developer keeps a shared file of "edits that worked" and pastes it into the prompt whenever the team tries another model. After the latest swap, the eval score barely moved.

This fits measured behavior: prompt gains are specific to the model they were tuned on. In benchmark evals, a gain of +30 points on one model family and +15 points on another each held only for its own model. One newer model had a failure mode that was not prompt-addressable at all.

In a cost-reduction search, the developer should therefore freeze the model first, then tune the prompt against the eval on that model alone. The old file's edits count as untested until they are re-measured there, and some failures may not respond to any wording.